**The advisor tool, omitted on a later turn**

The Claude API advisor tool (beta) lets the request's model consult an advisor model only on turns where it appears in `tools`. If a later request omits it, no consultation is possible on that turn. Earlier `advisor_tool_result` blocks can stay in the history without error, provided the `advisor-tool-2026-03-01` beta header is still sent. A 400 remains possible for two reasons. One is an advisor call that is still pending. The other is that the removal invalidates thinking blocks in the history, which matters where the history-editing check is enforced, as on every account for Claude Opus 5.6, Claude Sonnet 5.6, Claude Fable 5.2 and Claude Mythos 5.2.